Six changes between Java 8 and 17 that code reading had not predicted appeared once both versions were built and run. One was a bundle plugin that says SUCCESS while writing an invalid manifest; another, a direct buffer reported as memory-mapped on 17; a third, a build on JDK 13 to 16 that would have shipped classes labelled Java 8 that crash on Java 8. The original 946 tests matched across versions, and 50 new ones covering 25 untested critical rules (of 56) brought the total to 996, without differences. This was the code-modernization plugin's pilot on Eclipse Jetty's `jetty-util` module.